**Who owns Claude inside the organization**

Long-term success with Claude Enterprise depends partly on internal ownership, so an organization should name someone as program owner. Useful prompts, playbooks and Skills (folders of instructions, scripts and resources that Claude loads for specialized tasks) also benefit from curation. For that work, Anthropic suggests that the organization consider forming a lightweight group called a Center of Excellence. Naming the owner is the direct recommendation, while forming the group is an option to weigh.